**Getting both the answer and the retrieved articles back**

Callers of the chatbot in the Claude Cookbook's Python MongoDB RAG tutorial (March 2024) receive two values: Claude's answer as one string, and the compiled search results that were sent as context. The answer string is assembled by skipping any response block that is not text and concatenating the rest:

```python
response_text = "".join(block.text for block in response.content if block.type == "text")
```

Both values come from `handle_user_query`, and they are unpacked like this:

```python
response, source_information = handle_user_query(query, collection)
```